A community manager at an indie game studio, Tomasz posts trailers on YouTube and TikTok, chats with players on Discord and keeps small followings on Bluesky and Mastodon. Before adopting a scheduling tool, he needs to know whether it reaches all five places. The Antwork plugin in the Claude marketplace does, according to its listing. It names 14 networks that Antwork can plan, draft, schedule and publish to from chat: Instagram, TikTok, LinkedIn, YouTube, X, Facebook, Threads, Pinterest, Bluesky, Mastodon, Discord, Telegram, Slack and Google Business Profile. Tomasz finds YouTube, TikTok, Discord, Bluesky and Mastodon on that list, so each of his channels is covered.